**Auditing our policies for resolver addresses that sandboxes must not reach**

*Before installing self-hosted Claude Managed Agents on Kubernetes with `gateway` egress, I'd like to search our rules for DNS addresses that would trip startup. Is there a list?*

In both `gateway` and `closed` modes, a sandbox refuses to start if TCP port 53 is reachable at any of these:

| Service | Addresses |
| --- | --- |
| Amazon VPC's DNS | `169.254.169.253`, `fd00:ec2::253` |
| Azure's DNS | `168.63.129.16` |
| Google Cloud's DNS | `169.254.169.254` |
| LocalDNS on Azure Kubernetes Service (AKS) | `169.254.10.10`, `169.254.10.11` |
| NodeLocal DNSCache | `169.254.20.10` |

Exclude sandboxes from any network policy or host firewall rule of yours that opens one. `closed` mode additionally tests the servers in the pod's `/etc/resolv.conf`.